An inherited codebase for a furniture-assembly help bot comes with no deployment notes. After the move to the `anthropic` Python SDK 1.x, creating its client for Claude on Amazon Bedrock raises `ValueError` because no region is configured. The new owner is tempted to type in the first region that makes the error disappear.

The repair is to supply the real region, through the constructor argument or the `AWS_REGION` environment variable:

```python
client = AnthropicBedrock(aws_region=confirmed_region)
```

`confirmed_region` has to come from whoever runs the deployment. It is never invented. When env files, Dockerfiles, deployment manifests and AWS profile config do not settle the matter, record the call site as needing `aws_region=` or `AWS_REGION` and ask. The value `"us-east-1"` was the implicit 0.x fallback, used with a warning, and belongs in the code only if the application is confirmed to have been running on that default.